**I ran the client-letter skill for a quick status note and there's a bracketed tag above the letter. I figured that's a disclosure for the client, so I should leave it in, right?**

No, remove it. In the legal-clinic plugin from Anthropic's claude-for-legal repository, the client-letter skill puts this label above its brief status update template:

```
[AI-ASSISTED DRAFT — requires review per plugin config supervision step]
```

The tag is addressed to you, the student. It marks the letter as an AI-assisted draft that still needs the review your clinic's supervision setup calls for. It sits outside the letter body, and the skill says to strip it before sending. The skill's instructions add that if the label ends up in the client-facing copy, the skill has failed.